**I administer our Claude organization. Will all the Artifacts tools switch on by themselves, or do I have to enable them?**

It depends on the tool. Claude Design, Claude Slides, and Claude Docs turn on by default on October 15, 2026. The exception is HIPAA-enabled organizations, where that default doesn't apply. Claude Dashboards and Claude Motion work the other way: they remain off until an admin enables them. So three of the five tools come on without any action from you, unless your organization is HIPAA-enabled, and the two beta tools wait for you. You manage each one individually in Organization settings > Artifacts.